The detailed rating scale in the competitive-brief skill of Anthropic's product-management plugin is intended for deep-dive feature comparisons and runs from 0 to 5. A 5 is best-in-class and defines the standard others aspire to. A 4 is strong, meaning fully-featured and well-executed, and a 3 is adequate, meeting basic needs without differentiation. A 2 is limited (it exists but with significant gaps), a 1 is minimal (barely functional or in early beta), and a 0 is absent, meaning not available.